A new hire at a theater ticketing company opens the directory of instruction packs for Claude and finds `helper`, `tools`, `documents` and `files`. To learn what any of them does, she has to open it.

These packs are Agent Skills, and Anthropic's authoring guidance advises against all four names, for two reasons. Names such as `helper`, `utils` and `tools` are vague. Names such as `documents`, `data` and `files` are overly generic. All six use permitted characters (lowercase letters, numbers and hyphens), yet none says what the Skill is for.

The fix is to name the activity. Gerund form, a verb ending in -ing, is the suggested style because it describes the capability clearly. If `files` handles PDF seating charts, it becomes `processing-pdfs`. If `documents` writes staff guides, it becomes `writing-documentation`. The new value goes in `name` in each `SKILL.md`.